**Frequent contacts are not necessarily the right reviewers**

A colleague who fills your inbox may know little about the work you need checked. When Claude looks through connected email for reviewers, subject knowledge and a willingness to push back should count for more than message volume. Useful candidates include the owner of the decision your work feeds into, someone who has answered your questions on the topic, a person regularly copied on it, and anyone you have discussed it with. These criteria are written into the "phone a friend" example prompt from Claude Academy.